**LinkedIn Ads Skills by PaidSync.ai: An Overview**

LinkedIn Ads Skills by PaidSync.ai is a plugin in the Claude marketplace for advertisers who work in LinkedIn Campaign Manager. Its listing names six kinds of work: an account audit; a search for wasted spend by job title, seniority and company; a check of the Insight Tag and conversion tracking; review and building of Lead Gen Forms; campaign building; and a results recap.

The plugin has two kinds of component. One is a connector called Paidsync, which connects to `mcp.paidsync.ai`. The other is a set of six skills, one for each area of work:

- `linkedin-account-audit`
- `linkedin-campaign-build`
- `linkedin-conversion-tracking-check`
- `linkedin-lead-gen-forms`
- `linkedin-results-recap`
- `linkedin-wasted-spend`

Data can reach the skills by either of two routes. A user can supply files exported from Campaign Manager, or the skills can work live through the bundled PaidSync connector. According to the listing, the skills request the user's approval before they make any change.

Of the six, `linkedin-account-audit` takes the broadest view, since it examines a Campaign Manager account from end to end. Its order is stated explicitly: conversion tracking comes first. Beyond tracking, the audit looks at how campaign groups and objectives are arranged, at targeting and the size of the resulting audiences, at the Audience Network and Audience Expansion settings, and at bid strategy, among other items.